Zoom admin scopes are OAuth permissions whose names end in `:admin`. The authentication guide of the Zoom plugin, in Anthropic's knowledge-work-plugins repository, lists four of them, separately from common scopes such as `user:read`:

| Scope | Description |
|---|---|
| `user:read:admin` | Read all users |
| `user:write:admin` | Manage all users |
| `meeting:read:admin` | Read all meetings |
| `account:read:admin` | Read account settings |